Four regional volunteer coordinators at a food bank each keep their own Google Sheet of donations, and each has laid it out differently. Tomas, who prepares the yearly summary, needs a single orderly file.

Autosheet, a plugin in the Claude marketplace that runs a spreadsheet agent directly in Google Sheets, lists two everyday tasks that match his problem. It can clean up and restructure data into organized rows, columns and sheets, and it can consolidate multiple spreadsheets into one. The first task deals with the inconsistent layouts, and the second brings the four files together.

Tomas describes the outcome to Claude in plain language and provides a Google Sheets URL or ID, and Autosheet launches an agent that does the work and returns the result. Autosheet works with any spreadsheet the user can edit, and Tomas grants access to his Google Sheets through OAuth.